**Why can't I see my subagent typing?**

*So I enabled `event_deltas[]` on my Claude Managed Agents session stream, and the main agent's text previews nicely. But when a subagent is working, I get no partial text from it. Did I misconfigure something?*

Nothing is misconfigured. In the Managed Agents beta, a stream connection previews just the thread it is reading. The session-level stream reads the primary thread, and previews from child threads are never cross-posted there. To watch a subagent's text while the model generates it, open that subagent's own thread stream at `GET /v1/sessions/{session_id}/threads/{thread_id}/stream` and opt in with `event_deltas[]` on that connection too, since the opt-in is per connection.